Two sisters who run a bakery each pay for their own Claude plan. One carries an iPhone and the other an older Android phone, and both want to know if their devices qualify for the custom main-screen panels that Claude makes.

The Claude changelog of December 14, 2026, sets out the requirements for these Home Screen widgets, which are in beta. On iPhone and iPad, the Claude app offers them on iOS 26.4 and later. On Android, they need version 12 or later. The plan matters as well: the beta is for Pro, Max, and Ultra plans, and the entry lists the account type as Individual. Each sister therefore checks two things, her phone's system version and her plan. If both qualify, she updates the Claude app and asks Claude in a chat to make a widget.